Hand-written mapping code is the chore that appears when you keep your own Model Context Protocol (MCP) client, say one attached to a local stdio server, and want to pass its tools, prompts or resources to Claude. MCP types and Claude API types differ, and something must bridge them. An MCP SDK in your language (the TypeScript MCP SDK is one example) handles the connection, and it has to be installed next to the Anthropic SDK. The bridging itself is already written: it ships with the Anthropic SDK as the client-side MCP helpers.